Where an undocumented body property sits in a Claude API request decides which Anthropic Java SDK method adds it.

| Builder | Add with | Read back with |
|---|---|---|
| Params class, such as `MessageCreateParams` | `putAdditionalBodyProperty()` | `_additionalBodyProperties()` |
| Nested class, such as `Metadata` | `putAdditionalProperty()` | `_additionalProperties()` |

The arguments have the same form at both levels, a property name followed by a `JsonValue`. For security reasons, neither method should be fed anything other than trusted input data. The nested form looks like this:

```java
Metadata metadata = Metadata.builder()
    .putAdditionalProperty("secretProperty", JsonValue.from("42"))
    .build();
```